**Fields of `code_execution_result`**

`code_execution_result` is one of the content forms of a `code_execution_tool_result` block in the Claude API's beta Messages API. It has two strings, `stdout` and `stderr`, and a number, `return_code`. Its own `content` field is an array whose entries have type `code_execution_output`, and every entry carries a `file_id` string. None of these fields is optional.

```json
{
  "type": "code_execution_result",
  "stdout": "42\n",
  "stderr": "",
  "return_code": 0,
  "content": [{"type": "code_execution_output", "file_id": "<file id>"}]
}
```